**Q: I sent an edited conversation through the Message Batches API, got a 200, and concluded preserved thinking isn't enforced for us. Valid test?**

It isn't: the Message Batches API returns 200 either way. A proper probe sends the model your code targets an edited history of its own, with a `thinking` block after the edit, the `thinking-binding-controls-2026-08-01` beta header and no `prefix_mismatch_behavior` field. Send the unedited history too, as a control. A 400 that the unedited request doesn't get means the Claude API's preserved-thinking check returned its error. Entries of `thinking_mismatch_allowed` mean blocks failed to match but no error came back. An empty array proves nothing, so confirm separately that the check is running for your request.